"Confirm access and send traffic" is the final step in offering zero data retention (ZDR) to end customers on Amazon Bedrock. It has two parts in a fixed order. First, ask your Anthropic account team to confirm that ZDR is on. Second, move the traffic of your eligible end customers to the AWS account that you set up. Hold off on telling end customers that ZDR applies until that point.